**`manifestSha256` for HTTPS marketplaces**

`manifestSha256` is a field for plugin marketplace entries in Claude Desktop on 3P whose `source` is `"url"`, the type used for marketplaces hosted over HTTPS. It holds the SHA-256 digest of `marketplace.json` in hex. When the fetched file has any other digest, Claude Desktop refuses it. Setting this field is also how a `url` marketplace is pinned to an exact version.